The Python reference custom tool loop for Claude Managed Agents answers tool calls side by side. It is built on `asyncio` and `AsyncAnthropic`, and it awaits the two functions that the developer provides: `call_tool`, which executes a tool, and `approved_by_user`, which asks for approval. Both must be declared `async`, and both receive the call's name and input.

```python
approved = await approved_by_user(call.name, call.input)
text = await call_tool(call.name, call.input)
```